**Q: Which KMS permissions does my own login need to attach a customer-managed key on Claude Platform on AWS? I assumed only Anthropic needed access.**

Your identity needs access too. When you attach a customer-managed encryption key (CMEK) to a workspace on Claude Platform on AWS, the principal you're signed in as must hold three permissions on that key:

- `kms:DescribeKey`
- `kms:Encrypt`
- `kms:Decrypt`

All three are required, and missing permissions are one of the known reasons an attach fails. Because this platform has no **Verify** step, the gap appears only when you try to attach the key. Grant whichever permissions are missing to the signed-in principal, then click **Save** again.